**So if I tell Claude to get a contract signed via PaperOffice, Claude signs it on my behalf?**

No. PaperOffice states plainly that "Signatures stay with people." In the PaperOffice plugin for Claude, the work is divided into two steps. Claude's part is to send the signing request. The signer's part is to sign on the signing page, using an SMS code. Requesting e-signatures is one of the actions the plugin gives Claude, while the signature itself always comes from the person who was asked to sign.